**Attaching phone numbers to a Zoom Phone common area**

A common area in Zoom Phone receives phone numbers through POST `/phone/common_areas/{commonAreaId}/phone_numbers`, the operation known as `assignPhoneNumbersToCommonArea`. Detaching needs two path parameters, the common area's ID and the phone number's ID:

```
DELETE /phone/common_areas/{commonAreaId}/phone_numbers/{phoneNumberId}
```

The Zoom Phone API gives this removal call the operation ID `unassignPhoneNumbersFromCommonArea`. As with other Phone endpoints, the paths are relative to the base URL `https://api.zoom.us/v2`.